A freelance illustrator tracks far more than food. She takes her temperature on waking, notes her cycle, swims three times a week and meditates for ten minutes before work. She asks whether all of that can be recorded from the chat window where she already enters her meals.

With the Levels connector for Claude, it can. The connector links a Claude chat to Levels, a service that connects a continuous glucose monitor, food logs and lab results. Besides meals, it can log exercise, sleep, weight, water, mindful time, basal body temperature, menstrual flow and notes. Her swim counts as exercise, her meditation as mindful time, and her waking temperature as basal body temperature. A remark that fits none of the other types can be logged as a note.